"Outline with Claude, then personalize" is a practice Claude Academy recommends for repurposing content on Claude.ai. Claude generates the structure of the content, and the user then adds their own unique insights. An artifact that gathers all the outputs in one view supports this step: seeing the formats together streamlines review and helps pinpoint the areas that need refinement.